**Finding the quoted passage and its document**

To show a user which words Claude relied on and which document they came from, an application reads two fields of each citation in the Claude API response. The passage is in `cited_text`, and the document's name is in `document_title`. A third field, `type`, states the citation format, and plain text documents produce the value `char_location`. Those three fields look like this for a help center article sent as plain text:

```json
{
  "type": "char_location",
  "cited_text": "Once your order ships, you'll receive an email with a tracking number. ",
  "document_title": "Order Tracking Information"
}
```